Mixed traffic, with bug fixes in one request and heavy retrieval in the next, should not all receive a coding-tuned advisor prompt. If the application already computes a signal for workload type, it can use that signal to gate the prompt, so a Claude Haiku 4.5 executor gets the Haiku coding block on coding jobs only. Otherwise, keep Anthropic's standard suggested blocks for call timing and for handling advice. Those are the two routes for mixed workloads on the Claude API's advisor tool (beta), where the executor consults a higher-intelligence model mid-generation.